**Using a connector that isn't listed in Claude's directory**

When a user has the URL of a connector but can't find it in Claude's Connectors Directory, the connector can still be added. The route is a custom connector, meaning one the user adds by URL. This works because listed and self-added connectors share the same technology, and listing is a choice that is left optional. The same route is open for a connector that does have a directory listing. Custom is the label for connectors that Anthropic hasn't reviewed.